A city parks department keeps a tree inventory and has Claude write care notes for each tree in one bulk job. The Go code pairs the first answer with the first tree, the second with the second, and so on, and a willow ends up with pruning advice for an oak.

The Message Batches API on Claude Platform returns results in any order, so matching by position is a bug. Each `anthropic.MessageBatchNewParamsRequest` in the Go SDK has a `CustomID`, a label chosen by the developer, such as `"request-1"` or `"tree-4821"`. The label comes back as `result.CustomID`, which serves as the lookup key:

```go
treeByID := map[string]string{"tree-4821": "willow", "tree-4822": "oak"}

stream := client.Messages.Batches.ResultsStreaming(ctx, batch.ID, anthropic.MessageBatchResultsParams{})
defer stream.Close()
for stream.Next() {
    result := stream.Current()
    fmt.Println(result.CustomID, treeByID[result.CustomID])
}
if err := stream.Err(); err != nil {
    log.Fatal(err)
}
```